If four threads in a Claude Managed Agents session all work through the same minute, that minute is counted once, not four times, in the figure that runtime cost is priced on. Overlap between concurrent threads is not multiplied by the number of threads. The figure is reported in the session's cumulative usage snapshot, the `session.usage` event, under the name `active_seconds`.